A research associate has a finished Excel model for a newly covered company and needs its numbers laid out as tables in a Word report, without retyping them. The initiating-coverage skill, part of the equity-research plugin in Anthropic's anthropics/financial-services GitHub repository, handles this in Step 2 of Task 5 (Report Assembly). Claude is told to use its XLSX skill, the built-in skill for reading Excel files, to open `[Company]_Financial_Model_[Date].xlsx` and extract the tables. That one workbook holds both Task 2's modeling tabs and Task 3's valuation tabs. The instruction is to create all 12-20 tables with proper formatting. Five are named: summary financials, the full income statement, revenue by product, revenue by geography and comparable companies. Another 7-15 additional tables make up the rest. Task 5 must not start unless Tasks 1-4 are complete.